Higher-risk actions get checked before execution, and those the safeguards flag as risky are blocked, when Claude Code is running in auto mode. Because this checking depends on classification systems, Anthropic warns that it does not eliminate risk. A user of Claude Code's auto mode gets a screening step for riskier actions, with that stated limitation.